**A colleague told me to "run the oracle and the null" on my Claude eval. What are those, and can I just call the grading function on them?**

An oracle is something that has to pass: the reference answers, or an input that must succeed. It should score around 100%. A null is something that has to fail: empty output, or the same constant answer for every case. It should score around 0%.

Calling the grading function alone isn't enough. Push both through the whole path, runner plus grader, the same way real cases travel. An oracle well below 100% or a null well above 0% signals a problem to fix before the first paid full run.